**Discipline-specific instructional models**

"Discipline-specific instructional models" is a pedagogical commitment in the Pedagogy (P) criteria of Anthropic's k12-teacher-skills rubrics, and it means that the rubrics branch by subject. Math rubrics measure full standards coverage and student discourse. Science rubrics require inquiry, writing and quantitative reasoning. Social studies rubrics focus on sourcing and argumentation. ELA has a branch of its own as well.